**Questions and answers: what Notability Learn does and what is planned**

*What problem is Notability Learn meant to solve?*
Learn is the AI study layer of the note-taking app Notability. Senior Engineer Matt Todd said most student notes are "one touch," meaning they are created and never viewed again. Learn aims to provide exam prep from those existing notes, with nothing extra for the student to assemble or organize.

*What has shipped?*
Learn offers three kinds of material, and Claude writes all of them. Flashcards come from a user's notes and met a years-long user request. Multiple-choice quizzes have an "Explain This" button, with Claude supplying the questions and the explanations. With live Smart Notes, a student hits record and Claude builds a structured summary of the audio in real time.

*What was the team building?*
At the time of Anthropic's customer story on Notability, it was building a study flow on three pillars. Students would memorize with spaced-repetition flashcard decks, practice with multiple-choice quizzes, and test themselves in an exam mode. That mode mixes multiple-choice, fill-in-the-blank, true or false, and mix and match questions into one exam.

*What was only being explored?*
The team was exploring a note-library chat. Product Manager Alison Wu said of it: "Imagine being able to ask a question and get an answer grounded in everything you've ever written or saved."

*What is the longer-term vision?*
Chief Product Officer Marc Provost wants a fully agentic Learn that looks at notes and previous quizzes to generate the most personalized next step. His examples were a visualization to explain a concept, a burst quiz on weaknesses, and a quick two-minute explainer to review on the go.